Before a campaign goes out or gets a send time in GoHighLevel, the user of the Email Marketing for GoHighLevel plugin sees the exact subject, who the sender is, which audience will receive it and how large that audience is, and the date with its time zone. The scheduling or sending comes after those details are shown. The skill that handles this step is `schedule-email-campaign`.